**How to stop loading every tool definition upfront with tool search in the Claude API**

Suppose your agent has 50 tools. Loading all 50 schemas at the start occupies part of the context window before any work begins, and the `tool_result` blocks returned by tool calls then add to that load turn after turn. A long-running agent in this position can exhaust its context before it finishes. Tool search on Claude Platform addresses the definitions part of the load: it holds tool definitions outside the context window until Claude asks for them.

1. Check that the feature fits. Tool search suits an agent with 10 or more tools, most of which go unused on a given turn. It is also worth adding when baseline context usage, meaning the space consumed before the conversation builds up, becomes noticeable.
2. Mark the tools that should wait with this setting:

```
defer_loading: true
```

3. Add a tool search tool to the agent's tools.
4. Let Claude discover the deferred tools on demand.

Expect a tradeoff. Looking up a tool takes one extra turn, which adds a small amount of latency. In exchange, baseline context usage falls by a large amount.

If the tool list is large but fixed and your concern is cost, prompt caching is the right choice: cache the stable definitions once and reuse that cached prefix across thousands of requests.